Carlos, a data engineer, wants to count how many searches each agent ran and whether the calls succeeded. His teammate only wants to skim what happened.

The Multi-Agent Research System, the Python `research-agent` demo in the `anthropics/claude-agent-sdk-demos` repository, writes a log for each need in `logs/session_YYYYMMDD_HHMMSS/`. The teammate reads `transcript.txt`, which shows the agent, the tool and the input:

```
[RESEARCHER-1] → WebSearch
    Input: query='quantum computing 2025'
```

Carlos parses `tool_calls.jsonl`, which holds structured JSON lines. These abbreviated examples show two event types:

```json
{"event":"tool_call_start","agent_id":"RESEARCHER-1","tool_name":"WebSearch",...}
{"event":"tool_call_complete","success":true,"output_size":15234}
```

A `tool_call_start` event carries `agent_id` and `tool_name`, which give Carlos his count of searches per agent. A `tool_call_complete` event carries `success` and `output_size`, which report whether a call worked and the size of its output.